**`credentialKind` value `inferenceCredential` for plugin marketplaces (Claude Desktop)**

`inferenceCredential` is a value for `allowedPluginMarketplaces[].credentialKind` that Claude Desktop added, then in beta, in v1.32352.0 on 2026-08-17. It is meant for `url` marketplaces, which are hosted `marketplace.json` manifests, and specifically for those on the inference gateway's own origin. With this value, marketplace fetches carry the same bearer credential that the app already sends to the gateway for inference.